Three people at lunch wonder whether one status-page tool could fit all their work. One is moving a billing system to a new database, one is preparing a product release, and one runs a study with several lines of inquiry going at once.

All three cases match what the Project Artifact plugin is designed for: migrations, launches and research efforts. The plugin, which generates a tabbed project status page and publishes it as a claude.ai artifact, also covers any other initiative with multiple workstreams tracked over time. A workstream is one strand of work within the larger project. The shared trait in the three colleagues' jobs is that several strands move in parallel and people need to follow them across weeks or months.